**We run Claude on Amazon Bedrock and want zero data retention just for our own staff's usage. Which linking procedure applies?**

For zero data retention (ZDR) for your company's own use, ask your Anthropic account team how to start. Don't follow the standard linking steps in Anthropic's Verification Portal. To get ZDR or Enterprise Frontier Safeguards (EFS) on Amazon Bedrock, the link starts from AWS.

The three Bedrock cases split like this. EFS has its own procedure, Enterprise Frontier Safeguards on Amazon Bedrock. ZDR for your end customers has another, Set up ZDR for your end customers. ZDR for internal use, your case, begins with the account team. Sort out which case you're in first, since you can't unlink a linked account yourself.